**Checking an organization's members from the terminal with the Claude API**

A single shell command is enough to see a page of an organization's members as JSON. With an API key stored in `ANTHROPIC_API_KEY`, run:

```bash
curl https://api.anthropic.com/v1/organizations/users -H 'anthropic-version: 2026-10-21' -H "Authorization: Bearer $ANTHROPIC_API_KEY"
```

The key travels after the word `Bearer` in the `Authorization` header, and double quotes let the shell expand the variable. The `anthropic-version` header is optional here. The request that curl makes is `GET /v1/organizations/users`, known as List Users.